A Claude plugin is a package that bundles skills, MCP connectors, and commands and agents so that all of them can be added to Claude as one unit. Plugins are added in claude.ai or in the Claude desktop app. Each one is saved to the user's account, which means that a plugin added in either place is also available in Cowork and in Claude Code with no second installation.